`meeting_uuid` is the identifier field in Zoom RTMS start webhooks for both meetings and webinars; webinar payloads do not use `webinar_uuid`. Video SDK payloads differ, carrying `session_id` in its place along with `rtms_stream_id`, `server_urls` and `signature`. The RTMS lifecycle guide in the partner-built Zoom plugin for Claude shows the Video SDK form:

```json
{
  "event": "session.rtms_started",
  "payload": {
    "account_id": "abc123",
    "object": {
      "session_id": "SessionABC...",
      "rtms_stream_id": "stream123==",
      "server_urls": "wss://rtms-sjc1.zoom.us/...",
      "signature": "pre_computed_signature"
    }
  }
}
```